Can you warm the prompt cache ahead of a Claude Haiku 4.5 conversation that runs on a fixed thinking budget? No. A thinking budget cannot be attached to a Messages API request whose `max_tokens` is 0, because `budget_tokens` has to fit below that limit. For this reason, cache pre-warming is incompatible with extended thinking, the deprecated Claude Platform feature that sets a budget for earlier models.